**The Project tag of the Zoom Whiteboard API**

Project is the largest tag in the Zoom Whiteboard API, with 12 operations in the Zoom plugin's Whiteboard reference. Six of them handle projects and their subprojects: listing all projects, creating one, getting one, updating its basic information, deleting it, and listing its subprojects. The calls appear below in that order.

```
GET    /whiteboards/projects
POST   /whiteboards/projects
GET    /whiteboards/projects/{projectId}
PATCH  /whiteboards/projects/{projectId}
DELETE /whiteboards/projects/{projectId}
GET    /whiteboards/projects/{projectId}/subprojects
```